"Our customers have it already, so I should be able to switch it on for us," writes Tomás, who manages the employee Claude organization at a vendor of property-maintenance dispatch software. He holds no admin role on the organization that serves those customers.

What he wants is Enterprise Frontier Safeguards (EFS), a beta feature, for the company's internal organization, the separate one for staff use of Claude. Customers having EFS doesn't let him make the link. Linking requires an admin of both the customer-traffic organization and the internal one, so Tomás has to ask such a person to do it. The link is permanent.

His own part comes afterwards: once the organizations are linked, he can set up EFS himself in the Claude Console, in a new workspace. Until then, he shouldn't open the Verification Portal or accept terms from the internal organization, because either can block the link.